On Monday morning a marketing lead reports that her mock-up tool in Claude is gone, and a colleague says he cannot start conversations at all. Their administrator, Amara, wants to see whether one setting or two changed. The Claude Compliance API activity feed, `GET /v1/compliance/activities`, lists organization settings changes as `ClaudeOrganizationSettingsUpdated` activities, and the two settings have separate entries in the `updates` array. `chat_enabled` records a change to the organization's chat setting, and `claude_ai_design_enabled` records a change to its Claude Design setting.

```json
[
  {"type": "chat_enabled", "previous_value": true, "current_value": false},
  {"type": "claude_ai_design_enabled", "previous_value": true, "current_value": false}
]
```

For both types, `previous_value` and `current_value` are optional and hold a boolean or null, giving the state immediately before and immediately after the change.